### When a host and an administrator both supply managed settings

An IDE extension or an Agent SDK application that embeds Claude Code can pass managed settings to the sessions it starts. If the organization's administrators have deployed their own managed tier as well, Claude Code needs a rule for whether the host's settings count. That rule comes from whichever admin source Claude Code picks by rank, and user, project, and local settings files aren't in scope for it. The Managed-only key that holds this choice is `parentSettingsBehavior`.